The Ruby LSP plugin for Claude Code includes navigation and refactoring capabilities. For navigation, it offers find references and workspace-wide symbol search, where a symbol is a named element such as a class, module or method. For refactoring, it offers rename symbol along with extract-to-variable and extract-to-method. It also supplies code actions for quick fixes. An example request from its marketplace listing is "find all references to UserController."